**Helping non-Playwright tools locate Chromium in a cloud session**

Tools other than Playwright need a way to locate the Chromium that is built into Claude Code cloud sessions. On November 4, 2026, version 2.1.318 supplied one by adding the names that Chrome usually goes by. A tool running in a cloud session can reach the built-in browser through either `CHROME_PATH` or `google-chrome`.